# Architecture decision record: no custom summarizer for the data-analysis agent

**Status:** accepted

**Background.** Our agent runs long analyses through the Claude API on a model with preserved thinking, and it sends thinking blocks back with each request. It has no history management yet. An engineer proposed writing a summarizer that condenses old turns and retains the last three verbatim.

**What the proposal would cost.** A summarizer of our own needs no beta header or API parameter, because it runs in our code. In exchange, we would own the timing, the summarization call, the prompt and the rewrite of the history, and we would send the summary as our own message. With the API's compaction feature, Claude produces the summary on the server and it stands in for the older turns, so the summarization code disappears from our plan.

**The deciding requirement.** The three retained turns must keep their thinking. On models with preserved thinking the methods differ:

| Method | Retained turns keep thinking |
| --- | --- |
| Compaction on demand (we request the summary) | Yes, under specific conditions |
| Compaction at a token threshold (API compacts at a trigger) | No |
| Our own summarizer | No; the thinking fails the prefix check |

**Decision.** Adopt compaction on demand. Keeping recent turns with their thinking is one of three needs that point to it over the threshold kind; the others are controlling when compaction occurs and being unable to pause for a summary.

**Rejected alternative.** A custom summarizer fits a team that already operates one and whose summary replaces the entire history. Neither describes us.

**Consequences.** We depend on a beta feature, we write the loop that requests and swaps in the summary, and we must satisfy the conditions that keep thinking valid.